A locksmith who works alone wants his ad to say he answers in 15 minutes and is the best in the county. On busy days he cannot always pick up that fast, and he has nothing that ranks him against competitors.

Both lines run into the ad copy rules of the ad-manager skill in Anthropic's Small Business plugin. The first rule is never to state a response time the owner cannot meet. Once "We answer in 15 minutes" is written into an ad, it becomes a promise the owner will be held to. The second rule is to avoid superlatives the owner cannot back. A claim like "Best in the county" invites a challenge and reads as noise. Under these rules, Claude keeps a response time only if the locksmith can meet it and leaves out an unsupported superlative.